November 5, 2025 is the date on Anthropic's notice that one of Claude.ai's built-in features was on its way out. The notice said that more powerful code execution capabilities were taking the feature's place. The feature being replaced was the analysis tool, introduced a little over a year earlier, on October 24, 2024, to let Claude write and run JavaScript code in Claude.ai.